Scraped supplier webpages feed a dropshipping catalog writer built on the Claude API. The developer's shortcut is to paste each fetched page into the `system` prompt so that Claude has the product details up front.

A supplier, or anyone else who can edit that page, could hide instructions in it that try to redirect Claude. This attack is called indirect prompt injection, and the same risk comes with inbound email, user uploads and third-party API responses. Content of this kind should be treated as untrusted. It belongs inside a `tool_result` block, the block that answers Claude's tool call, and stays out of `system` prompts and plain user `text` blocks:

```json
{
  "role": "user",
  "content": [
    {
      "type": "tool_result",
      "tool_use_id": "toolu_01",
      "content": "Steel water bottle, 750 ml, matte black."
    }
  ]
}
```